A senior associate asks what will be left for lawyers to do if an AI system writes the first drafts. Anthropic's guide "Claude for the legal industry" describes a division of labor. The work legal teams tend to bring to Claude first is document-heavy and follows a standard shape, and a human reviews it before it ships. Claude takes on the drafting so that reviewers can focus on work that requires judgment, such as client counseling and final contract review. The guide lists use cases for in-house teams and for different legal practices, but calls those lists illustrative rather than exhaustive. It says legal use cases continue to expand as model intelligence and tool use evolves.